Step 1, Initial Data Collection, opens the company research workflow of the initiating-coverage skill in Anthropic's anthropics/financial-services repository. It starts with the company website: About pages, product pages, customer case studies and key metrics. If the company is public, it downloads the latest 10-K from SEC EDGAR, the most recent 10-Q and the latest DEF 14A proxy statement, noting filing dates. It then reads the latest earnings transcript, the most recent investor presentation and press releases from the last 12 months, and documents the founding date and story, headquarters, employee count, products or services and key customers.